**Where `disableAllHooks` is set decides the refusal you see**

If your organization turns off hooks from installed plugins through managed settings, Claude Code refuses a mod with the reason `disableAllHooks in managed settings`. Put `disableAllHooks` in any settings file that isn't managed settings, and the reason starts with `only managed plugins and built-in plugins run`. Setting `allowManagedHooksOnly` produces that second reason as well. Both appear in the debug log after `hooks module`, the mod's name, and `not loaded:`.